**`client.beta.sessions.events.stream` as a custom tool loop, and its gaps**

`client.beta.sessions.events.stream(session.id)` can drive a basic Python handler for custom tools in Claude Managed Agents (beta). `call_tool` and `approved_by_user` are your own functions.

```python
def send(e):
    client.beta.sessions.events.send(session.id, events=[e])

def result(event):
    return {
        "type": "user.custom_tool_result",
        "custom_tool_use_id": event.id,
        "content": [{"type": "text", "text": call_tool(event.name, event.input)}],
    }

with client.beta.sessions.events.stream(session.id) as stream:
    for event in stream:
        match event.type:
            case "agent.custom_tool_use":
                match event.evaluated_permission:
                    case "allow":
                        send(result(event))
                    case "ask":
                        approved = approved_by_user(event.name, event.input)
                        send({
                            "type": "user.tool_confirmation",
                            "tool_use_id": event.id,
                            "result": "allow" if approved else "deny",
                        })
                        if approved:
                            send(result(event))
            case "session.status_idle" if event.stop_reason.type != "requires_action":
                break
```

Dropped streams, restarts, and confirmations for built-in or MCP tools go unhandled. A call that closes during approval, after an interrupt or another client's denial, still gets run. For production, consider the tool runners in the Python, TypeScript and Go SDKs, which reconnect for you.